Infor M3 supplies no routings to the Claude for Manufacturing plugin. A plant with M3 connected is therefore still asked for its routing export during setup and is spared only the part master, while a plant with NetSuite live is asked for neither. A similar rule covers maintenance: once a CMMS (maintenance management system) connector has the status `live (custom)`, maintenance history need not be uploaded. These conditions belong to the skip rules of bulk document intake, Step 2 of the plugin's `onboarding` skill.